**For reconnect dedupe in Claude Managed Agents, I planned one collection for history ids, another for live ids, plus a `contains` check. Overkill?**

Yes, a single `HashSet<String>` named `seenEventIds` does it in Java. The history loop fills it by calling `add` for every past event. The live loop calls `add` again and uses the return value: false means the id was already there, so the event is skipped.

```java
var seenEventIds = new HashSet<String>();
for (var past : client.beta().sessions().events().list(session.id()).autoPager()) {
    Optional<Map<String, JsonValue>> obj = past._json().orElseThrow().asObject();
    seenEventIds.add(obj.orElseThrow().get("id").asStringOrThrow());
}
for (var event : stream) {
    Optional<Map<String, JsonValue>> obj = event._json().orElseThrow().asObject();
    if (!seenEventIds.add(obj.orElseThrow().get("id").asStringOrThrow())) continue;
    // handle the new event
}
```

`stream` comes from `streamStreaming(session.id())`, opened before the history loop. Iterating it directly needs Java SDK 3.3.0+.